**Q: My prompt tells Claude to "return JSON with the event name and date," but the first key sometimes comes back as `title`. Do I just need to word the prompt more forcefully?**

Use a JSON schema. When JSON is requested only through the prompt, Claude might pick different field names from one reply to the next, such as `title` in place of `name`. A JSON schema is a list of the fields you want and the value type for each. Send it in the `output_config` parameter of your Claude API request, a feature called structured outputs. With Claude Opus 5 (`claude-opus-5`), a finished reply then follows the schema; on models later than Claude 5.5 it might not. Before using the JSON, check `stop_reason` in the response to confirm that Claude finished: `end_turn` means it did.